Instead of adding a runtime dependency to Anthropic's TypeScript SDK, a contributor is expected to use a platform API. A normal dependency is acceptable for a package imported solely for its types. When a security floor is needed, it is scoped to one major version and written as:

```
"pkg@N": "^N.x.y"
```

Such entries belong under `pnpm.overrides`, as the `CLAUDE.md` guide of the anthropic-sdk-typescript repository specifies.